**Q: Quo plus Claude: what does Claude do with the conversations, and what would I ask it?**

Search, analyze, and summarize them. Quo's listing in the Claude marketplace says Claude can do those three things with the customer conversations in Quo, a business phone system, in order to surface insights. The listing gives three example questions:

- "Why are we losing deals?"
- "What do customers love about our service?"
- "What complaints show up most often?"

The first concerns lost sales, the second positive feedback, and the third recurring problems. These are offered as examples of the insights Claude can surface once Quo is connected and Claude has access to calls, text messages, and contacts.